Selling the same proposal-writing software to customers on different clouds, a vendor wants every deployment to let a second model pick up a turn that Claude refused. The engineers need to know where that works.

Refusal handling with Resumable Messages (beta header `resumption-2026-10-08`) covers this, and it is in beta on each of these platforms:

- Claude API
- Amazon Bedrock
- Amazon Bedrock (bedrock-runtime)
- Claude Platform on AWS
- Claude Models on Google Cloud, both Anthropic managed and Google managed
- Microsoft Foundry

Two limits apply on Amazon's side. Neither Amazon Bedrock nor Amazon Bedrock (bedrock-runtime) offers the feature in AWS GovCloud. On bedrock-runtime it works through InvokeModel only, so a deployment there that calls Converse has to move to InvokeModel before it can use the handoff.